A bout of flu cost Priya, a repeat bar taker, a long stretch of study time. She wants to see where she stands, and she suspects she needs to cut down to whatever matters most before exam day.

The `study-plan` skill in the Law Student plugin of Anthropic's claude-for-legal repository has a flag for each need.

```
/law-student:study-plan --status
/law-student:study-plan --cram
```

With `--status`, the skill reports what is scheduled today and this week, the score trend, the subjects that are slipping and the next scheduled session for each subject. With `--cram`, it forces cram mode, which means 80/20 prioritization of high-yield topics, a daily volume of MBE practice and a taper in the last 2-3 days. Priya can check her status first and then decide whether to force cram mode.